**Gamma only makes slide decks, correct?**

No, slides are one of several formats. Gamma, a visual communication platform powered by Claude and listed on the Claude Marketplace, can also build websites, one-pagers, proposals, reports and social content. All of these are made in the same platform as the presentations. A team that uses Gamma for a deck could, for example, also produce a one-pager or a proposal on the same subject there. The listing describes this range of formats under the heading "Go beyond slides."